**Briefing: "Agents that remember" at Code w/ Claude 2026**

"Agents that remember" is a session at Code w/ Claude 2026, listed on claude.com. Its format is a workshop, and its subject is memory for agents built on Claude.

The listing opens with the problem that the workshop addresses: "Every time you close a session, your agent loses everything it learned." The word "session" has two meanings here. The workshop is a session of the event, while the session in the quoted sentence is a period of work with an agent, which ends when it is closed. According to the listing, whatever the agent learned during that period is gone once it ends.

The second sentence of the listing tells participants what they will do about this: "In this workshop, you'll wire persistent memory onto a Claude agent." Persistent memory means memory that lasts after a session closes, in contrast to the loss described in the first sentence. The participants are the ones who do the wiring, and the thing they add the memory to is a Claude agent.

The listing is at https://claude.com/code-with-claude/session/sf-ext-agents-that-remember.